**Is anyone exempt from Inference hooks out of the box?**

*New setup. Who gets skipped by default, and what does being skipped cover?*

Nobody is skipped by role at the start. Claude Enterprise Inference hooks send what you choose to check to your AI security server for an allow or deny verdict, and the exclusion list begins empty. With no roles excluded, every governed request is inspected, unless **Inspect** is set to **Only selected roles**.

Once you exclude a role, the exemption reaches uploads too. If **Check files** (a beta setting) is on, a member who is left out of inspection has no file check, and your organization's file size limit doesn't apply to that member. Being left out requires both an excluded custom role and being set to **Custom roles**.